**Unsupported numbers in a proposal**

The proposal-builder skill in Anthropic's Small Business plugin (GitHub repository anthropics/knowledge-work-plugins) includes a reference file, `gotchas.md`, that lists failure modes which lose money or lose the job. Its premise is that a proposal is a binding document, so a mistake in one has a dollar value attached. Two of its entries deal with figures that look credible but rest on nothing.

The first is a quantity estimated from a photo. A photo with no reference object in it cannot establish dimensions. According to the file, photos establish make, model, condition and access, but not size, and a square-footage guess that comes in 30% low turns a profitable job into a loss the owner cannot renegotiate. Claude is told to avoid a line such as "Approximately 4,200 sq ft based on the photos." The recommended reply offers two routes:

```
Square footage not determinable from the photos — nothing in frame for scale.
Two options: give me the number, or I price it per-unit and add a line that
adjusts on field verification.
```

The second is an invented rate. When the owner's history holds no comparable (a similar past job to price from) and the rate card has no entry, Claude is told to leave the price empty and ask:

```
Line 4 — Controls integration: $______

No comparable in your history, nothing in the rate card. Everything else is
priced. Give me a number and it's ready.
```

The file's reasoning is that labor rate is the owner's core economics. A blank is honest and takes the owner five seconds to fill. A fabricated figure takes ten minutes to notice, may never be noticed, and can either lose the job or lose money on it.